# Worked example: how a Python function becomes an MCP tool definition

With version 2 of the MCP Python SDK, you write a tool as a Python function and place `@mcp.tool()` on the line above it, where `mcp` is your server object. This is the top of a tool that searches a fictional room booking API:

```python
@mcp.tool(annotations=ToolAnnotations(read_only_hint=True))
async def find_available_rooms(
    day: date, hour: int, people: int = 1
) -> dict[str, Any]:
    """Find rooms that are available for one hour and seat enough people."""
```

None of this code reaches Claude. The SDK builds a tool definition from the function, and Claude receives that instead. Its main parts are:

```json
{
  "name": "find_available_rooms",
  "description": "Find rooms that are available for one hour and seat enough people.",
  "inputSchema": {
    "type": "object",
    "properties": {
      "day": {"type": "string", "format": "date"},
      "hour": {"type": "integer"},
      "people": {"type": "integer", "default": 1}
    },
    "required": ["day", "hour"]
  },
  "annotations": {"readOnlyHint": true}
}
```

Compare the two piece by piece:

- The function name supplies `name`, and the docstring supplies `description`.
- The input schema lists the inputs Claude can send, with types taken from the type hints. `day: date` turns into a string with the format `date`, and `hour: int` turns into an integer.
- `day` and `hour` have no default value, so they appear in `required` and Claude must send them on every call.
- `people: int = 1` carries its default into the schema. Claude may omit it, and the value is then 1.
- The Python argument `read_only_hint=True` is written as `"readOnlyHint": true` under `annotations`.

Claude depends on the name, the description and the input schema to call the tool correctly, so all three need to be clear.